**Q: Adding thinking-drop logging to a streaming Claude client written in Python. Any traps before I ship?**

Two. First, location: with the beta header `thinking-binding-controls-2026-08-01`, the Messages API puts `input_transformations` on the `message` object in `message_start`. It appears again in the final `message_delta` only after a mid-stream server-side model fallback, so reading only the last event usually misses it.

Second, unknown values: later checks add `type` and `reason` values, so skip what you don't recognize instead of raising. With `message` as the parsed JSON from `message_start`:

```python
TYPES = {"thinking_dropped", "thinking_mismatch_allowed"}
REASONS = {"prefix_binding_mismatch", "model_binding_mismatch",
           "organization_binding_mismatch"}

for entry in message.get("input_transformations", []):
    if entry["type"] in TYPES and entry["reason"] in REASONS:
        print(entry["path"], entry["reason"])
```

This applies to thinking-capable models such as Claude Fable 5.2.